**Choosing a Claude Platform learning resource: a decision guide**

Anthropic provides five learning resources for Claude Platform (the Claude API, its SDKs and its tools). They differ in what they hand you, so the useful question is what you want to have in front of you when you open the link.

*If you want an application that you can deploy*, go to the Claude Quickstarts. These are deployable applications built with the Claude API, and they live on GitHub at https://github.com/anthropics/claude-quickstarts.

*If you want to be taught in sequence*, take one of the Courses at https://academy.claude.com/courses. They consist of step-by-step lessons on building with Claude.

*If you want code to reproduce in your own project*, open the Claude Cookbook at https://platform.claude.com/cookbook, which collects replicable code samples and implementations.

*If you are taking a common use case to production*, read the use case guides. They are in-depth production guides for building common use cases with Claude.

*If an unfamiliar word is what stops you*, consult the Glossary, which covers key terms and concepts for working with Claude and language models.

The first and third choices are the easiest to confuse, since both offer working material. A Quickstart is described as an application to deploy, while a Cookbook entry is described as a sample or implementation to replicate. A developer who asks "what can I deploy?" belongs in the `claude-quickstarts` repository, and one who asks "what code can I reproduce?" belongs in the Cookbook.